**Q: Opus 4.6 and Opus 4.8 are both $5/$25, so running the same documents through either should cost the same, yes?**

The rates per million tokens match, but the token counts won't. A tokenizer splits text into the tokens that you are billed for, and Claude 4.7 and later models, along with Claude Mythos Preview, use a newer one. It produces approximately 30% more tokens for the same text than the previous tokenizer, which Claude Sonnet 4.6 and earlier models use. Claude Opus 4.8 is in the newer group, while Claude Opus 4.6 predates Claude 4.7.

Treat 30% as an approximation, because the exact increase depends on the content and the workload shape. The newer tokenizer also contributes to those models' improved performance on a wide range of tasks.